**Docker on macOS and the Docker check (nextflow-development skill)**

The nextflow-development skill in Anthropic's bio-research plugin has an installation guide that treats macOS separately from Linux. On macOS it gives no package commands and instead says to download Docker Desktop from https://docker.com/products/docker-desktop. To verify that a Docker installation works, the guide runs the `hello-world` image:

```bash
docker run hello-world
```